**The notice says to ask an organization owner. Is anyone else able to help?**

*I have Can manage for Security posture in claude.ai. The page is off, tells me to ask an organization owner, and our Owner is on leave. Am I stuck until she's back?*

Not necessarily. Although the notice names an organization owner, a **Primary owner** or a member whose custom role has **Owner access** can also turn the page on. Those members, like Owners, see a **Turn on** button.

While the Security posture page is off, everyone who can see it gets no results and the message **Security Center is off**. You get the notice and no button because your only access comes from a custom role's **Security posture** row. The same happens with either setting in that row, **Can view** or **Can manage**.